**I'm scripting our setup for Claude on Google Cloud's Agent Platform. How do I create the data controls object for a project, and how do I delete it later?**

You do neither. In the Claude API beta, a `BetaGoogleManagedProjectDataControls` object can be read and updated, but it cannot be created or deleted. Your organization has exactly one for each Google Cloud project that it has proved it owns.

The object's `type` is always `google_managed_project_data_controls`. Its other fields are `cmek` (the customer-managed encryption key control), `storage` (the customer-owned storage control) and `project_number` (the owning project's number, in decimal). Read it with `GET /v1/organizations/providers/google/projects/{project_number}/data_controls`, sending `google-managed-data-controls-2026-09-01` in the `anthropic-beta` header.